**Mid-conversation system messages for required tool calls on Claude Fable 5.2**

A mid-conversation system message is a `role: "system"` message added during a Messages API conversation. On Claude Fable 5.2, where forced `tool_choice` returns a 400 error, it carries the instruction for a tool call that the application requires. Append it after the latest `user` turn, name the tool, state that the call is required for this turn, and tell Claude to open its response with it. The feature exists only on certain platforms. For calls that aren't required, the instruction goes in the `user` turn.